**Memo test: omitted versus summarized thinking**

The memo test in the Claude Cookbook's Latency Optimization guide (November 2, 2026) streamed one adjudication memo with adaptive thinking, five times per `display` setting. The screen stayed empty for 64.5s without streaming, 26.3s when streaming with thinking `"omitted"`, and 4.2s with thinking `"summarized"`. Showing the thinking shouldn't change how long an answer takes. The small differences in answer and finish time fell within run-to-run variance.